Calendar access in Claude on Android lets Claude read and manage the user's calendar. Claude requests the access if it is not already granted. To check availability, it reads the calendar and identifies free slots. To create an event, it prepares the details and adds the event, including recurring ones such as "Create a recurring workout session every Tuesday and Thursday at 6 AM." The ability to edit an event depends on the user's ownership of that event.